# Data retention arrangements and Claude Opus 5.6

Most migration work for Claude Opus 5.6 happens in request code, but one requirement depends on how the organization's account is set up. The model is a Covered Model, and it requires 30-day data retention unless the organization is eligible to use it with zero data retention (ZDR). Claude Opus 4.1 through 5.5 and Claude Sonnet 5, 5.5 and 5.6 are not Covered Models, which makes the requirement a breaking change for migrations from them. On the Claude API, a request that fails the requirement returns a 400 error.

Three kinds of arrangement lead to three outcomes. An organization on standard data retention has nothing to change. An organization with Enterprise Frontier Safeguards ZDR can use Claude Opus 5.6 under that arrangement. Every other ZDR arrangement is called Legacy ZDR, and it is the case that needs investigation before any traffic moves. Not all Legacy ZDR organizations can use the model, and some need approval or must accept terms first.

An organization whose Legacy ZDR arrangement doesn't cover Claude Opus 5.6 still has a route to the model. It can enable 30-day retention for a workspace and send `claude-opus-5-6` requests from that workspace.

The scope of that setting matters. It applies to the whole workspace, so the organization has to separate its workloads. Those calling Claude Opus 5.6 run in the workspace with retention enabled. Any workload that needs Legacy ZDR stays in a different workspace and uses a model that doesn't require retention.